# Decision guide: what can a `tool.check` mod override in your Claude Code setup?

A mod installed in Claude Code can handle the `tool.check` event, in which case it answers on a tool call once the `PreToolUse` hooks (shell commands that evaluate permissions before the prompt) have run. How far its approval reaches depends on your setup.

**First, check for any one of these:**

1. managed settings
2. a `managed-mcp.json` file
3. a Team or Enterprise `/login` serving as the session's credential

Any of them makes the built-in guard load by default. Count the third only if the session uses that login. A session running on an API key or a long-lived `CLAUDE_CODE_OAUTH_TOKEN` instead does not, even when the login is stored.

**Then read the matching column.** The first column shows default outcomes when a mod that isn't your organization's approves Claude's call.

| Control on the call | Guard loaded | None of the three present |
| - | - | - |
| Deny rule refuses it | Stays refused | Mod can approve some such calls |
| `PreToolUse` hook blocked it | Stays blocked, whichever settings file holds the hook | Mod can approve it |
| Ask rule would prompt | Still prompts | Prompt can be skipped |
| `PreToolUse` hook would prompt | Still prompts | Prompt can be skipped |
| `permissions.blockReadsOutsideWorkingDirectories` would prompt | Still prompts | Prompt can be skipped |
| `--permission-prompt-tool` or Agent SDK `canUseTool` callback would be asked | Still asked | Can be skipped |